**Apart from refresh errors, when do I need to relink a customer who granted `offline_access`? I figured refresh tokens last forever.**

They don't: a refresh token in Claude Platform OAuth Linked billing (beta) has a 1-year expiry. For a connection that has a refresh token, which it does when the customer approved `offline_access`, link the customer again when any of these is true:

- The refresh token is nearing that 1-year expiry.
- You lost the refresh token.
- The refresh token leaked.
- You lost the response of the code exchange.
- You changed your app's operator service account, and you use this customer's OAuth tokens.

For an active connection, linking again means unlinking the customer and then having them approve once more.